**Briefing: how early users worked with agent view in Claude Code**

Anthropic announced agent view on May 11, 2026 as one place in the Claude Code CLI to manage, visualize and interact with every Claude Code session a user has. In the same announcement, Anthropic described four patterns it had seen among early users.

**More sessions at once.** Developers dispatched several ideas together, each optionally paired with a skill. When they came back, a list of pull requests was ready for review.

**Long-running agents.** Some users kept looping jobs in the view, such as PR babysitters and dashboard updaters. For jobs of this kind, the next run time appears directly in the list.

**Moving between separate sessions.** A developer partway through one session pressed the left arrow, started a related task or asked a quick question about the codebase, and then used the right arrow to get back to the original work. Peek, the preview of a selected session's last turn, displayed the answer once it landed.

**Checking what shipped.** Each row has a status indicator, and peek shows a title. Together they make it easy to scan for the sessions that produced a pull request.

These four patterns are Anthropic's own observations of early use, reported on the day the feature was introduced.